Moving a legal-pad-to-task-list app from one Claude model to another was supposed to be a one-line change. The developer kept every other request setting identical, yet the token counts in the logs shifted, and she suspects a bug.

The likely explanation is effort, the Claude Platform setting that determines how many tokens Claude spends on a response. Every model has its own calibration, so a level such as `medium` does not behave identically from one model to the next. A value that was tuned for the old model is therefore only a starting guess for the new one.

She can measure the new model by sending the same real request at each effort level it supports, changing only `output_config={"effort": ...}` in the Claude Messages API call. Output tokens, thinking tokens, time and the answers themselves then show which level suits the app.